A staffing agency's Slack bot reminds employees who forgot to put a client code on their Cowork cloud work. It treats every empty label field as a forgotten code, and people are complaining about reminders that they can't act on.

The bot reads `tags` from the Compliance API's remote session endpoints, which serve Claude Enterprise organizations. An empty object is ambiguous there. A session without tags has `{}`, but so can a session in cases such as these:

- It is in a project.
- It is stored under a customer-managed encryption key.
- Its organization isn't eligible for tags.

These are examples and may not cover every case. Before sending a reminder, the bot can check `claude_project_id` on `GET /v1/compliance/apps/sessions/remote`, since users can tag only sessions that they own and that are outside a project. Even then, `{}` doesn't prove that someone forgot.